`BetaManagedAgentsBedrockSession` is the object type returned by the beta Get Session (Amazon Bedrock) endpoint of the Claude API, `GET /anthropic/v1/sessions/{session_id}`. It represents a Managed Agents `session` on Amazon Bedrock. In the example 200 response, the JSON body identifies itself with a `type` field whose value is `session`, shown here beside the session's `id`:

```json
{
  "id": "sesn_011CZkZAtmR3yMPDzynEDxu7",
  "type": "session"
}
```

The other fields of the example are omitted from this excerpt.